A hobbyist added result checking to her Rust weather chatbot and made it too strict. When a tool answered that a city could not be found, her checker rejected the reply for having the wrong shape. Tools that never described their output were rejected too.

The Rust Model Context Protocol (MCP) client tutorial, built on `rmcp`, makes two exceptions at the top of `validate_tool_output`, the method that checks a result against the tool's `outputSchema`:

```rust
let Some(validator) = self.output_schemas.get(name) else {
    return Ok(());
};
if result.is_error.unwrap_or(false) {
    return Ok(());
}
```

Here `output_schemas` maps tool names to compiled `jsonschema::Validator`s, and `result` is a `CallToolResult`. A tool with no compiled validator is skipped. A result with `is_error` set is exempt as well, because an error result carries a message rather than data. Only successful results from tools that declared a schema continue to validation.